**Troubleshooting: `auth.claude.com` doesn't accept a client assertion**

This entry covers Claude Platform OAuth (beta). A client assertion is the JWT that your identity provider signs so that your OAuth app can authenticate. When one fails, decode it and work through these checks.

**Is `aud` correct?** It must be one audience only: the **Expected audience** on the app's **Client authentication** tab. A client ID doesn't belong there, and neither does an endpoint address such as `https://auth.claude.com/v1/oauth/token`.

**Are all five claims present?** A payload needs `iss`, `sub`, `aud`, `iat` and `exp`:

```json
{
  "iss": "https://idp.example.com",
  "sub": "workload:prod:claude-integration-backend",
  "aud": "https://auth.claude.com",
  "iat": 1791230000,
  "exp": 1791230300
}
```

Compare `iss` character by character with the issuer URL registered through Workload Identity Federation. If the app defines a subject pattern, test `sub`, your back end's subject, against it.

**Is the lifetime too long?** Subtract the issue time `iat` from the expiry `exp`. The result can't exceed your issuer's maximum lifetime, 1 hour by default. The example spans 300 seconds.

**Which algorithm signed it?** Nine are allowed: `RS256`, `RS384`, `RS512`, `ES256`, `ES384`, `ES512`, `PS256`, `PS384` and `PS512`. Workload Identity Federation uses the identical list. Everything else is rejected, including `none` and the HMAC algorithms `HS256`, `HS384` and `HS512`.

**Does `kid` resolve?** The header's key ID must point to a key in your JWKS, your set of registered public keys. When that key declares an `alg`, it has to equal the algorithm used for the signature.

**Does another key lack a `kid`?** Inspect every signing key, not just the one in use. A single key without a `kid` makes the entire JWKS unusable.